Batching becomes unavoidable when a Claude Managed Agents (beta) agent tries to cross-check 80 sources by delegating each one to an agent on its roster. The pieces outnumber what the session can hold at one time, which is 25 child threads, the separate event streams where delegated agents work. Any task past that size calls for a dynamic workflow run: the agent writes a program that runs many agents in phases and combines their results. The setting is `"workflows": {"type": "enabled"}` in a `multiagent_20261001` block, a type unavailable on Amazon Bedrock.